**Runner hooks ignore the skip-verification variable**

Yusuf manages a self-hosted runner for Claude Code that uses Anthropic-managed git. As a workaround for certificate trouble he had set `GIT_SSL_NO_VERIFY`, but git commands in his `checkout` and `post-session` hooks behaved as if it were unset.

The Claude Code 2.1.359 release notes (January 5, 2027) recorded this as a breaking change for the self-hosted runner, in effect since 2.1.283. Under Anthropic-managed git, `GIT_SSL_NO_VERIFY` isn't passed on to `checkout` and `post-session` hooks.

For its address, Yusuf sets `GIT_SSL_CAINFO` instead. Because the behavior dates from 2.1.283, it also explains the symptom on runners with versions between 2.1.283 and 2.1.359.